A startup founder's investor slide is headed "Revenue by Month". A second chart lists products alphabetically, with labels turned sideways and a legend covering two bars. An adviser says the slides make readers do the work.

Each complaint maps to a design rule in the create-viz skill from Anthropic's Data Analyst plugin. A title should state the insight and not just the metric, and the skill's own example is "Revenue grew 23% YoY" in place of "Revenue by Month". Axis labels should be readable and not rotated 90 degrees if that is avoidable. The legend should be placed where it doesn't obscure data. Categories should be sorted by value instead of alphabetically, unless there is a natural order.

For the founder, products would be sorted by their value, while months would stay in calendar order because time supplies a natural sequence.